**Q: If I remember correctly, the plugin-settings skill treats everything after the second `---` in a `.local.md` file as the body and reads it with awk rather than sed. Correct?**

Yes. In the plugin-settings skill of the plugin-dev toolkit for Claude Code, a settings file has YAML frontmatter between two `---` markers, followed by a markdown body. The skill's bash pattern for extracting that body is:

```bash
BODY=$(awk '/^---$/{i++; next} i>=2' "$FILE")
```

The awk program adds one to the counter `i` whenever it meets a `---` line and skips that line. Once `i` has reached 2, it prints the lines that follow. `$FILE` is the path to the settings file, such as `.claude/my-plugin.local.md`. The body can contain task descriptions, additional instructions, notes, or prompts to feed back to Claude.